If a Cloud Functions workload is refused when it swaps its Google identity token for Claude API access through Workload Identity Federation, look first at whether the token has an `email` claim. No other problem on the Google Cloud side breaks the exchange as often as its absence. The fix lies in the URL used to fetch the token from the metadata server: include `format=full` in the query string.

```bash
curl -sS -H "Metadata-Flavor: Google" \
  "http://metadata.google.internal/computeMetadata/v1/instance/service-accounts/default/identity?audience=https://api.anthropic.com&format=full"
```